Roughly half the cost per task was the result in Anthropic's cookbook worked example, where a queue of independent tasks shared one static system prefix on the Claude API. Relying only on automatic caching would not deliver that sharing, since its savings accrue inside a single conversation, and there are cases where it adds cost with no return. The same reasoning applies when parts of a prefix change on different schedules. The change that produced the saving was one explicit prompt cache breakpoint on the static system prefix.